Half the formulas in a vice president's buyout workbook were written last quarter and still work. She wants the empty cells completed, and she worries that her tested calculations will be replaced along the way.

The lbo-model skill in the model-builder plugin of Anthropic's financial-services repository addresses this case. It notes that some LBO (Leveraged Buyout) templates come partially filled, and it tells Claude: "Don't overwrite working formulas unless specifically asked." If she wants an existing formula rewritten, she has to request it.

Her workbook also shades certain cells to show where typed numbers belong. The skill observes that templates often use color coding, borders or shading to mark which cells need inputs and which need formulas, and it tells Claude to respect those conventions. Both checks belong to the template analysis phase, which Claude completes before filling any formulas.